**Q: I turned off Claude Tag for our Slack workspace, which I thought disabled every channel under it. One channel is still getting replies. How?**

That channel most likely has its own On setting. A scope is a workspace or a channel, and each has an enable switch: `Enable Claude Tag in this workspace` or `Enable Claude Tag in this channel`. Turning a switch off stops Claude Tag in that scope, but a scope beneath it with its own On setting stays on.

Set the channel back to `Inherit` with the `Use inherited setting` link under its enable switch, and it will follow the workspace. These per-scope switches are an Enterprise-plan capability.